**Q: We configured a collector for Cowork monitoring and never touched anything about content. Can I assume no prompt text is being exported?**

Mostly, with one exception. If your organization has set neither the **Content capture** checkboxes in **Organization settings > Data and privacy** nor the `otlpContentCapture` managed configuration key on devices, Cowork's OpenTelemetry events carry metadata only on current versions of Claude Desktop, on the web, and in the mobile app. Some older versions of Claude Desktop do send content, such as prompt text, response text, or tool inputs, so machines running an outdated app can break that assumption. Cowork monitoring is a Team and Enterprise plan feature.